# Four orderings that matter when replacing an MCP tunnel connect token

Replacing the connect token of an MCP tunnel in Claude Enterprise involves several pairs of actions whose order is fixed. The connect token is what the tunnel client reads at startup, and an install of the tunnel stack disconnects when the token it uses is revoked.

**Revocation comes before Secret deletion.** Cleanup begins only when no install uses the old token, and it has two steps. An Owner (Owner or Primary Owner) revokes the token first. After that, the old Secret is deleted in each cluster that received a new one.

**Rollbacks to an old Secret end at revocation.** While a Helm switch is in progress, going back is a supported move: if the new pods don't become Ready, you keep the old token, set the old Secret name again in `tunnel.connectTokenSecret`, and apply that change. Once the Owner has revoked the old token, the rule reverses. From then on, don't roll back to any revision that names an old Secret.

**Logs come before removal.** Docker Compose switches tokens by briefly running a second tunnel client, whose container ID is held in the shell variable `$NEW`. If that client fails, read the cause and then remove the container, using the shell where the switch ran:

```bash
docker logs "$NEW"
docker rm -f "$NEW"
```

**Correction comes before the retry, and the retry begins at the top.** With the failed Compose client gone and the cause corrected, the switch starts over at its first step, **Store the new token**, which writes `data/connect-token`. Starting a second tunnel client follows that step, just as it did on the first attempt.